How much quality may slip, how much cheaper counts as cheaper, and which measured change should explain the saving? A developer lowering the cost of a Claude app with an eval answers these three questions in writing first, and only afterward launches the final run that tests model, prompt and effort together. Picking the answers after seeing that run's numbers is not allowed. The recorded answers are the adoption gates (quality band, cost margin, mechanism), and the run they judge is the joint confirm.